After trimming down his Claude Code setup, Marcus, a backend engineer, notices that the example prompts are gone and the tips that shipped with the tool no longer appear beside the spinner. His team's own custom tips still show, which puzzles him.

As of Claude Code 2.1.333, several features work only while their built-in plugins are running: `/stickers`, `/radio`, the shipped spinner tips and words, example prompts, and the mark in the tab title. Marcus had turned some of those plugins off, so the features they supply went away. Two things are exempt: tips from `spinnerTipsOverride` and words from `spinnerVerbs` still show without the plugins, which is why his team's tips survived. To get the shipped features back, he needs the matching built-in plugins running again, and `/plugin` is where they are listed.